**Q: Our new SSO provider is connected in Claude. How do I move a domain over to it, and does the switch roll out gradually?**

It isn't gradual: sign-in changes for everyone on that domain as soon as you save. In Claude centralized management, go to the **Domains** page and verify the domain if needed. Select the pencil icon in the **SSO sign-in at** column, clear the identity provider the domain uses now (if any), select the new one, and select "Save". Parent owners and admins manage domains, so one of them makes this change. It is part of the multiple identity providers beta, offered to parent organizations enrolled in centralized management on Enterprise plans and Claude Platform.